Rather than assembling a Managed Agents session request field by field, a Terraform configuration can render the whole body and expose it as a single output. The SDK's session-creation method accepts that body once you print it. For a working model of this pattern, look at `examples/managed-agents/coding-agent` in the GitHub repository `anthropics/terraform-provider-anthropic`. Its output is named `session_request`, and this command prints it:

```bash
terraform output -raw session_request
```